Kwame runs operations for a logistics firm and glued four sets of quarterly notes into one long text. Each set uses similar headings, and he can no longer tell where one quarter ends and the next begins.

The Claude Cookbook recipe "Using Haiku as a sub-agent" (published March 13, 2024), written in Python, shows a layout that solves this. Claude Haiku 5.5 sub-agents, the model calls that extract information from the PDFs, each produce a block of notes. In the combined output, every block appears inside an XML-style tag labeled with its quarter:

```
<info quarter="Q1">...</info>
```

The opening and closing tags mark the boundaries of one extraction, and the `quarter` label says which report it came from. The combined text with these tags is what Claude Opus 5.5 receives under "Extracted Information:". Kwame can wrap each of his four sets of notes the same way.